**`linked_organization_spend_limit_reached`**

`linked_organization_spend_limit_reached` refuses Claude API requests that an app bills to a customer through Linked billing, a Claude Platform beta feature. It has three possible causes: the spend cap that limits the app's monthly billing, the organization's **Monthly spend limit** on all of its usage, or a lack of credit that can pay. The error doesn't say which applies. Because the app can't see the customer's cap or how much of it is used, ask the customer to check all three.